Generator-verifier and orchestrator-subagent are two of the five multi-agent coordination patterns that Anthropic describes in "Building multi-agent systems: When and how to use them" (January 23, 2026). In generator-verifier, a generator and a verifier loop until the output is accepted, and the pattern suits quality-critical output with explicit evaluation criteria. In orchestrator-subagent, a lead agent plans and delegates, and each subagent ends after one bounded task. Anthropic recommends that pattern when the task breaks down clearly.